**I was about to write my own routing layer so that classifier refusals from Claude Fable 5 go to a second model. Does the platform already have something for this?**

Yes, look at the `fallbacks` parameter before building your own. It lets you handle a classifier refusal from Claude Fable 5 by retrying the request on another Claude model. The retry goes to a different Claude model and not back to `claude-fable-5`, so part of your design work is deciding which model suits the requests that get refused.

When budgeting, note that base prices differ across Claude models: Claude Fable 5 costs $10 / $50 per million input / output tokens, while Claude Opus 5.6, for instance, costs $4 / $20. Anthropic's "Refusals and fallback" guide explains how to use `fallbacks`.